**Decision guide: which part of the Blockworks plugin fits the request?**

The Blockworks plugin for Claude bundles four components: the Blockworks connector, the `crypto-research` skill, the `/research` command and the `crypto-analyst` agent. The last three each have a described job, and the shape of the request points to the one that fits.

**A question about one crypto subject or metric: `crypto-research`.** This skill answers crypto questions with Blockworks data. Its description says to use it when the user asks about a crypto asset, a protocol, an exchange, a fund, a token unlock or a governance proposal. It also covers market metrics such as price, TVL (total value locked), fees and revenue.

**A written document with citations: `/research`.** When the wanted result is a brief, this command is the match. It researches a crypto asset, protocol or topic with Blockworks data and then writes a cited brief.

**A question with several parts: `crypto-analyst`.** The agent is described as a crypto research analyst. It answers multi-part questions about assets, protocols and markets, drawing on Blockworks documents and Blockworks datasets. Comparisons and deep dives are among its stated uses.

| What is wanted | Component | Type |
|---|---|---|
| An answer about an asset, protocol, exchange, fund, token unlock, governance proposal or market metric | `crypto-research` | Skill |
| A cited brief on an asset, protocol or topic | `/research` | Command |
| A comparison, a deep dive or another multi-part answer | `crypto-analyst` | Agent |